Suppose a booking app on Claude Platform asks for an appointment reminder without saying whether it becomes a text or an email, who sends it, or whether anyone reviews it before delivery. Claude has no way to know the reply's purpose, destination, or reader unless the prompt says so. Facts such as "this is texted to the patient and nobody checks it first" close that gap. The part of the prompt that holds these facts about purpose, destination, and audience is called context.